One professor who studies how genetic differences cause disease and another who works on diagnosing rare genetic conditions are both senior researchers at Australia's Garvan Institute of Medical Research. The first is Joseph Powell; the second is Daniel MacArthur, who is jointly based at Garvan and the Murdoch Children's Research Institute. Each is a recipient of support through AI for Science, a program run by Anthropic.